A technology reporter doubts that companies previewing an AI model can change anything about it, and she suspects their comments are collected only for praise. Anthropic claimed otherwise in its February 9, 2026 article about customers who tested Claude Opus 4.6 before launch. It said these customers' honest assessments of what works and what doesn't directly shape the version of the model it ultimately ships. The company acknowledged that not all feedback on Claude Opus 4.6 was glowing and said that was the point. By its account, the process works only because teams are as candid about what is not working as they are about what is, and because they know their candor goes somewhere.